Priya runs platform engineering and can't tell why Claude has a database client in one Slack channel but lacks it in another. In Claude Tag, each channel session runs on an environment, which carries a setup script, environment variables, and a network access level. At session start, Claude uses the first one it finds:

1. The channel's **Environment** setting
2. A workspace channel rule matching the channel's name
3. The workspace's **Environment** setting
4. A channel rule for all workspaces matching the name
5. The **Environment** setting on the **Slack** page
6. The organization's default environment

The rule steps are skipped in conversations that don't use rules, such as Slack Connect channels, and when the setting a rule would replace is a self-hosted environment that's limited to some members or deleted. Where a guest puts Claude on channel-only access, the standard environment applies regardless.